# Four Ways to Inspect a Zoom App, Compared

The Zoom plugin for Claude, in Anthropic's knowledge-work-plugins repository, describes four inspection techniques in the Debugging Guide of its zoom-apps-sdk skill.

| Technique | Where it runs | Purpose |
|---|---|---|
| Browser preview | A browser outside Zoom | Testing the UI with mock data |
| Inspect Element | Zoom client on Windows | DevTools on the app panel |
| Remote debugging | Chrome | DevTools on the app's WebView |
| Request inspector | ngrok's local web UI | Viewing and replaying HTTP requests |

**Browser preview** is a fallback that the developer writes. A successful `zoomSdk.config` call means the app is inside Zoom, and a thrown error starts a preview with mock meeting and user data:

```javascript
import zoomSdk from '@zoom/appssdk';

async function init() {
  try {
    const config = await zoomSdk.config({
      capabilities: ['getMeetingContext', 'getUserContext'],
      version: '0.16'
    });
    initZoomApp(config);
  } catch (error) {
    initBrowserPreview();
  }
}
```

**Inspect Element** relies on DevTools support in the Zoom client's embedded browser. On Windows, open the app, right-click inside its panel and select "Inspect Element" if it is available.

**Remote debugging** is the alternative. Start Zoom with a remote debugging flag, open `chrome://inspect` in Chrome and find the app's WebView. Both DevTools routes share a limit: availability depends on the Zoom client version and settings, and not all surfaces support it.

**The request inspector** belongs to ngrok, the HTTPS tunnel to the local server. It lists all HTTP requests to the tunnel with request and response headers and bodies, and it can replay failed requests. The guide calls it invaluable for debugging OAuth redirects and API calls.